A voice-controlled kitchen display shows Claude's cooking tips as they arrive. When the cook asks a new question midway, the app merely ignores the remaining pieces of the old answer and lets them keep coming. The developer wants the old answer stopped.

The Anthropic TypeScript SDK gives two ways to cancel a streaming response: `break` out of the `for await` loop that reads the events, or call `stream.controller.abort()`.

```typescript
const stream = await client.messages.create({
  max_tokens: 1024,
  messages: [{ role: "user", content: "How do I fix a split sauce?" }],
  model: "claude-opus-5-6",
  stream: true
});
for await (const messageStreamEvent of stream) {
  if (newQuestionAsked) {
    break;
  }
  console.log(messageStreamEvent.type);
}
```

Here `newQuestionAsked` is the app's own flag, checked inside the loop. If the decision is made somewhere else, such as in the handler that detects the new question, that code can keep a reference to the stream and call `stream.controller.abort()`.